A crane hire company runs a small proxy whose only job is to sign a token, trade it for access to the fleet telematics service, and forward Claude's calls. The developer would like to retire it.

The telematics service follows RFC 7523, issuing access tokens in exchange for a signed JSON Web Token (JWT). The Claude Tag API, a beta restricted to Claude Enterprise organizations, has a credential type for this flow. With `auth.type` set to `oauth2_jwt_bearer`, Claude Tag signs the JWT with RS256, exchanges it at the URL in `token_endpoint`, and adds the resulting access token to Claude's request in the `Authorization` header.

The JWT stays valid for `jwt_lifetime_seconds`, an optional integer from 1 to 3,600 that defaults to 300. If the service wants a shorter window, the developer adds a setting such as `"jwt_lifetime_seconds": 120` inside `auth`.